The dispatcher is the component of self-hosted Claude Managed Agents that manages sandboxes on Kubernetes. It can delete sessions' files if you change its proxy or its `ANTHROPIC_BASE_URL` while it is running. For that reason, stop the dispatcher before making either change. This warning matters during upgrades from release 0.16.0 or earlier in which traffic passes through a proxy, firewall, or model gateway, because the network work may require giving the dispatcher a different route or address for reaching your server.